Marek wrote his own GitLab job on the `node:24-alpine3.21` image. The Claude Code installer finishes, yet the next step cannot find the `claude` command.

The installer places `claude` in `~/.local/bin`, and that directory isn't on PATH in this image. The quick-setup job for Claude Code in GitLab CI/CD, an integration currently in beta, handles this in its `before_script`:

```yaml
  before_script:
    - apk update
    - apk add --no-cache git curl bash
    - curl -fsSL https://claude.ai/install.sh | bash
    - export PATH="$HOME/.local/bin:$PATH"
```

The first two commands update `apk` and add `git`, `curl` and `bash`. The third runs the Claude Code installer. Marek had left out the fourth, the `export`, which puts `~/.local/bin` on PATH so that the job's script can call `claude`.